The end line in the math-proof plugin's siege skill is the marker a worker puts last in its answer file, with {Q} replaced by the query file stem:

```
=== END OF ANSWER {Q} ===
```

It is how a finished answer is told from one whose worker was cut off part-way by a usage limit, an error or its turn limit. The skill's bookkeeping script checks for the line; the orchestrating Claude Code session never does.